Risk detection has three prerequisites in self-hosted Claude Managed Agents, where it reviews agent sessions and reports risks. First, the server must run a release that includes the feature, and upgrading the server is the way to move to one. Second, the person turning it on needs the `admin` role in the console. Third, the server's inference credential must be able to call Claude Haiku 5.5, `claude-haiku-5-5`, at your inference provider.